**Checking thinking support before sending a request**

A model picker that builds a different `thinking` object for each Claude model can look up support at run time through the Models API, in `capabilities.thinking.types`. Two cautions apply. First, every key has to be read separately. Second, the Messages API may still reject a type that the model supports, for example because of the request's effort level (`output_config.effort`). Claude Sonnet 5.5 shows how: it accepts the `"between_tools"` type, yet that type returns a 400 error at `xhigh` or `max` effort.